**Partial success on a Claude Tag settings update?**

*Q: Say I send three settings in one Claude Tag API update and one is rejected. I expect the two good ones to be saved, so I only retry the bad one. Right?*

A: No, nothing from that request is saved. If the Claude Tag API rejects a single setting, it stores none of the settings that came with it. This holds for updates to Slack channels and to Slack workspaces alike. In your example the two acceptable values weren't stored either, so retrying only the rejected one would leave them unapplied. Fix the rejected setting and send all three again. The API is in beta and limited to Claude Enterprise organizations.